**Finance wants one link that shows what Claude costs, discounts and all. I assumed the headline input and output prices were the only ones published. Is there more?**

There is. The full Claude price list lives at https://platform.claude.com/docs/en/about-claude/pricing, and besides base prices it includes batch discounts and prompt caching rates.

Those extra lines can change an estimate considerably. Claude Fable 5.1, a legacy model, lists at $10 per million input tokens (MTok) and $50 per MTok of output, while Batch API requests get 50% off both. Its cache writes cost $12.50 per MTok for the 5-minute cache and $20 per MTok for the 1-hour cache, and cache reads cost $0.25 per MTok. Cache read pricing differs by model, so tell finance to look up each model rather than reuse one rate.